**Recent sessions in Claude Code's `/feedback` command**

`/feedback` gained a wider reach in Claude Code 2.1.141 (May 13, 2026). A report could include recent sessions from one of two time ranges, the last 24 hours or the last 7 days. The change was intended for issues that span more than the current session.